An operations lead has a long list for the coming quarter. His team's Qdrant vector search setup has to handle more data, some queries feel slow, users complain about poor matches, and the installed version is old. He wants to know whether one plugin touches all of these jobs or only the coding side.

Qdrant Skills, a plugin made by Qdrant and listed in the Claude plugin marketplace, describes agent skills in eight areas: scaling, performance optimization, search quality, monitoring, deployment, model migration, version upgrades and SDK usage.

His list lines up with four of them. Growing data falls under scaling, slow queries under performance optimization, poor matches under search quality, and the old installation under version upgrades. The other four areas, monitoring, deployment, model migration and SDK usage, are covered by the same plugin. He can check the description at claude.com/marketplace/plugins/qdrant-skills.